Changing how long an organization keeps chats, files, and projects does not move the window for event history in Anthropic's Compliance API. Content obeys the organization's configured retention rules (indefinite by default) unless a user deletes it sooner. Events become queryable within 1 minute of occurring and are retained for 6 years under a separate rule, the retention of the Activity Feed.